**529 on a retry that carried a fallback credit token. Bad token?**

A 529 doesn't tell you that the token was rejected. For fallback credit (beta on the Claude API), a 529 is what `strict` mode returns when redemption is unavailable. A token that fails a check in `strict` mode produces a 400 instead.

The other mode, `best_effort`, handles unavailable redemption differently: the retry is served at the normal price.

The outcome reason `temporarily_unavailable` means that the token from the refusal couldn't be checked. To redeem the credit in that case, send the same request again with no edits. The token lives for 5 minutes from the refusal, so the second attempt has to fall inside that window.